Collecting answers in a file that people fill in and return works when the responses stay with the document and recipients can use whichever PDF reader they have. The interactive PDF forms that Claude builds behave this way. Any PDF reader can open them, respondents type into fields, tick checkboxes and pick dropdown options, and the completed answers are saved with the PDF that gets sent back.